**What does `None` on a single key inside `multiagent` actually do? I'm cleaning up an agent in Python and want to be sure.**

It restores that one setting to its default, which is different from disabling it. In Claude Managed Agents (beta), `workflows` controls dynamic workflows, and its default is on. This Python SDK call therefore enables them:

```python
agent = client.beta.agents.update(
    agent.id,
    multiagent={"type": "multiagent_20261001", "workflows": None},
)
```

The outcome of a `null` depends entirely on what the setting's default is, so know the default before you send one. Passing `multiagent=None` is a separate operation that clears the whole block.